An admin or owner connected from a listed network can add a blocked teammate's address to the organization's IP allowlist, the beta list of IP ranges that covered requests must come from. The qualifying roles depend on the product. Claude Platform organizations let an admin or owner make the change. Claude Enterprise organizations require an owner or primary owner, because Enterprise admins are unable to change the list.